The reliable knowledge cutoff is the date through which a Claude model's knowledge is most extensive and reliable. For Claude Fable 5.2 it is June 2026, the same month as that model's training data cutoff. Claude Haiku 5.5 also has a June 2026 reliable knowledge cutoff. Claude Opus 5.6 and Claude Sonnet 5.6 reach further, to October 2026.